**In a tool loop, do I have to save Claude's own reply, or is adding the tool results to `messages` enough?**

Save the reply too. The Python tool use loop in the Claude Cookbook recipe "Tool search with embeddings" (November 24, 2025) appends every response to the message history right after the API call, before it looks at the stop reason:

```python
messages.append({"role": "assistant", "content": response.content})

if response.stop_reason == "end_turn":
    ...
```

`messages` is the list passed to `messages.create`, and it starts with the user's message. The whole `response.content` is stored under the `assistant` role, including any `tool_use` blocks, so the next request carries the full conversation. Tool results are added afterward as a separate entry, `{"role": "user", "content": tool_results}`.